An HTTP hook is a Claude Code hook handler declared with `"type": "http"`. Hooks run automatically at specific points in a Claude Code session. When the event of an HTTP hook fires, Claude Code sends a POST request to the address in the required `url` field, with the hook's JSON input as the body and `Content-Type: application/json` as the header. The endpoint replies in the JSON output format that command hooks use. Error handling for HTTP hooks differs from that of command hooks.

```json
{
  "type": "http",
  "url": "https://hooks.example.com/pre-tool-use"
}
```